# Worked example: a database backup that Claude can run in the background

An operations agent on the Claude API, using a model that supports async tools and with the wait tool (`wait_20261101`) declared, has three custom tools: `backup_db`, `cancel_job` and `apply_migration`.

**Choosing when to go async.** Async is decided call by call, and only custom tool calls qualify. The team weighed three policies: treat every backup call as async, do so only when a backup is unfinished after a few seconds, or let Claude choose through an input of their own. They picked the third and added `run_in_background`:

```json
{ "type": "tool_use", "id": "toolu_01", "name": "backup_db", "input": { "run_in_background": true } }
```

The input has meaning only because the application reads it. The call becomes async when its first result is a running result, marked by `status`:

```json
{
  "type": "tool_result",
  "tool_use_id": "toolu_01",
  "content": "Started job 54. The backup is still running.",
  "status": "running"
}
```

**Why the text says "job 54".** `cancel_job` accepts a job ID, so Claude needs the number to stop the backup. If several backups run at the same time, each late result (output sent after the first result) repeats its ID, which can help Claude tell which call it belongs to. The first result stays short and omits the database server's own messages, since text from sources outside the application's control doesn't belong there.

**Guarding the migration.** Claude can call a risky tool while the backup is in progress, before an approval or check has passed. The handler for `apply_migration` therefore looks up the backup's state itself and refuses to run until the backup has succeeded.